**`managed-settings.json` for a GitHub-hosted marketplace**

This Claude Code `managed-settings.json` registers an organization's plugin marketplace from a GitHub repository and turns on its plugin suggestions:

```json
{
  "extraKnownMarketplaces": {
    "your-marketplace": {
      "source": {
        "source": "github",
        "repo": "your-org/your-marketplace"
      }
    }
  },
  "pluginSuggestionMarketplaces": ["your-marketplace"]
}
```

The `extraKnownMarketplaces` entry declares the source for the name `your-marketplace`, using `"source": "github"` and the `repo` value. The `pluginSuggestionMarketplaces` array then allowlists that same name so Claude Code can suggest the marketplace's plugins.